Some payroll problems appear only when totals are compared with other records. A run whose gross pay differs from the previous period by more than 10% is reported to the owner together with what drove the move. Where a business tracks labor to jobs, a mismatch between labor hours and job hours is reported as well, and so is labor charged to a job lacking an active work order. The anomaly rules of payroll-prep, a skill in Anthropic's Small Business plugin, group these three as cross-checks.